The README of launch-your-agent, Anthropic's Claude Code skill for building on Claude Managed Agents (CMA), points to an outside authority for the API. It says "The CMA documentation is the source of truth for the API" and gives the address https://platform.claude.com/docs/en/managed-agents/overview. The repository also carries its own references, such as verified API call shapes.